When the Claude Agent SDK for Python connects to Claude Code, it validates that the Claude Code version meets the minimum. Users who already have Claude Code 2.0.0 or higher can disable that step; for anyone on an older build this is not recommended, since some functionality may break. The switch, available from SDK version 0.1.4, is the environment variable `CLAUDE_AGENT_SDK_SKIP_VERSION_CHECK`.